Priya is a regulatory lawyer who spends her mornings on one client's agency inquiry and her afternoons on another client's comment letter. She wants the work she does for each client to draw only on that client's facts.

The matter-workspace skill in the regulatory-legal plugin, part of Anthropic's claude-for-legal repository on GitHub, handles this. A matter workspace keeps one client's or engagement's context separate from every other, and the skill manages those workspaces: it creates, lists, switches and closes them, and it can detach the active one.

The skill is meant for two occasions. One is a practitioner like Priya working across multiple clients or matters. The other is a substantive skill in the plugin needing to know which matter it is working in. Priya reaches it with `/regulatory-legal:matter-workspace`.